A satellite-imagery analytics company buys Claude Enterprise seats. Its firmware developer uses the chat interface for design questions and Claude Code for refactoring, and he asks which of the two can run without Anthropic storing his prompts.

Only one has a path to zero data retention (ZDR). The Claude Teams and Claude Enterprise product interfaces are not ZDR-eligible, so the chat interface is out. The single exception is Claude Code on Claude Enterprise, which has its own ZDR offering. That offering is separate from legacy zero data retention (Legacy ZDR), the arrangement that covers eligible Claude API features, so an existing Legacy ZDR arrangement does not cover Claude Code on Claude Enterprise. The offering is available only to qualified accounts on Claude Enterprise and requires separate enablement by Anthropic. The company needs to qualify and have Anthropic enable it before the developer counts on it.